Before anyone edits a project, a team may want to know which parts would stop working on Claude Haiku 5.5. Claude can produce that list without touching the code when it is given this prompt:

```text
/claude-api list what breaks moving to claude-haiku-5-5. Don’t edit code.
```

Once the team is ready for the actual changes, a different instruction has Claude migrate the project:

```text
/claude-api migrate this project to claude-haiku-5-5
```

The tool behind both requests is the `/claude-api` command.